# Briefing for Reviewers: Reading Output from the roll-forward Skill

**What it is.** The roll-forward skill is part of the month-end-closer agent plugin in anthropics/financial-services, an Anthropic repository on GitHub. It has Claude build a schedule for a balance-sheet account showing that the beginning balance, plus activity, less reversals, arrives at the ending balance, with each component tied to the general ledger (GL). The repository's README says that its agents draft work for review by a qualified professional, do not post to a ledger, and stage every output for human sign-off.

**What you receive.** The output has two parts. One is the roll-forward table, whose "ties to" column cites a GL query or a document for every line. The other is a foot check, a test of whether the schedule adds up, which shows pass or fail along with any unexplained delta.

**What an activity citation contains.** For each activity line, the skill directs Claude to run a GL query through the internal-gl MCP, its route to ledger data, and to cite that query. The query combines account, date range and journal-source filter.

**What the foot check tests.** The schedule must satisfy `X + A + B − C − D + E + F = Y`. X and Y are the beginning and ending balances. A is additions, B is accruals booked, C is reversals of prior accruals, D is payments or settlements, E is reclasses or adjustments, and F is foreign exchange translation.

**What a fail means.** When the two sides differ, the difference counts as an unexplained item. Claude's instruction is to show that gap openly instead of plugging it, meaning forcing the totals to agree with a balancing figure.